**Old access tokens stay dead after a customer links again**

An access token in Claude Platform OAuth linked billing (beta) is valid only for the connection that issued it. Once that connection ends, a request with the token can get 403 `user_profile_billing_not_authorized` or 401 `authentication_error`, and a later relink doesn't change that. Switch to the new connection's access token. When the status is `connected`, the token is current, the connection isn't brand new and the `403` continues, send a refused request's ID to Anthropic support or your Anthropic account team.